An advisor may ask Anthropic's Claude for Financial Advisors plugin to read an alternatives platform beyond the usual five. The alts-brief skill gives that platform a separate `source-extract` subagent dispatch in the same message as the rest, hands it the Step 1 alts-book schema, and lists it in the brief's Sources line. The standard five are always sent, unless tools turn up for more than one liquid-book platform. In that case only those platforms' Step 2 liquid-book reads are held until the advisor answers a book-of-record question; the remaining reads leave in the first message.